A data analyst who works with VoiceOver types `/plan` in Claude Code before asking for changes to a reporting script. He waits for a spoken confirmation of the switch, hears none, and types the command again in case it was lost.

The silence is a known limitation of Claude Code's screen reader mode, the opt-in mode that replaces the visual terminal interface with plain, linear text. Claude Code doesn't announce a permission mode change made with a command, and entering plan mode with `/plan` is one such change.

If he wants to hear which permission mode he is in after switching, he should cycle the modes with `Shift+Tab`. Claude Code then announces the mode he lands on, for example `[plan mode on]` or `[accept edits on]`. The announcement is printed once and isn't repeated on later redraws.